**Decision guide: which tool setting in the Claude Agent SDK fits the need?**

**The agent has to do something, not only describe it.** It needs tools. Without them Claude's only output is text; with them it reads files, runs commands, searches code, and interacts with external services. Start from the built-in set, which is the same one that Claude Code runs on.

**There are many tools, and preloading all of them is undesirable.** The built-in `ToolSearch` tool covers this case by finding and loading tools dynamically when they are needed.

**One tool must never execute.** Add it to `disallowed_tools` in Python or `disallowedTools` in TypeScript. That list blocks a tool no matter what the other settings say.

**The question is how closely a person should supervise.** Set `permission_mode` in Python or `permissionMode` in TypeScript. Claude picks the calls, but the developer controls whether they run, and this option expresses how much human oversight is wanted. The mode does not act alone, because the SDK weighs it with the allow and deny rules in a fixed order.

**Several calls to a read-only custom tool are running one at a time.** Sequential execution is the default for custom tools. Setting `readOnlyHint` in the tool's annotations enables parallel execution. Both SDK languages take that field name from the MCP SDK.

**A blocked call should not go unnoticed by the agent.** The SDK already handles this: Claude receives a rejection message when a tool is denied. It then typically attempts another approach or reports that it was unable to proceed.